**Q: Our root is added to the Claude Enterprise MCP tunnel, and an intermediate under it signs our server certs. The chain leads to the root, so that counts, right?**

It doesn't. A server certificate that you issue for an MCP tunnel in Claude Enterprise must be signed directly by a certificate authority (CA) that is active on the tunnel. A signature from an intermediate beneath the root isn't a direct signature by the root, and the intermediate itself doesn't meet the CA type requirement of a private, self-signed root.

"Active" means that the CA has been added to the tunnel and isn't revoked or expired. The server certificate must also be within its own validity period, so check its dates along with the status of its issuer.